**I read that self-hosting the sandbox gives Claude Managed Agents different compliance coverage. True?**

That's mistaken. Neither environment option changes the compliance coverage of Claude Managed Agents (beta), and neither changes how long it keeps conversation history. A self-hosted sandbox moves the execution of bash and file tools onto your infrastructure, while a cloud environment runs them in a sandbox that Anthropic manages. In both setups the conversation history and tool results go to the Managed Agents service, which Anthropic operates. That flow is how the model receives the result of each tool call. What self-hosting does let you do is run tools on hosts that you configure, log, and audit.